# The Core Maintainer role in the Model Context Protocol project

Core Maintainers provide project-wide technical leadership for the Model Context Protocol (MCP). Entry to the role is by invitation, following sustained contribution as a Maintainer. A candidate needs six or more months as a Maintainer or in equivalent standing, a record of sound judgment on project-wide decisions, and trust across organizations.

Two routes lead into the group. A majority of Core Maintainers can nominate someone, whom the Lead Maintainers then approve, or the Lead Maintainers can appoint a person directly. Removal is also in the hands of the Lead Maintainers.

The duties are broad. Core Maintainers steward the design principles and the roadmap and hold to long-term restraint in how the protocol evolves. Contested and cross-cutting technical questions come to them, as do governance matters. They represent the project externally, plan succession and watch the health of the community. Attendance is expected at the Core Maintainer meeting, held every two weeks, and at Steering Group meetups.

Matching privileges come with these duties. Core Maintainers vote on Specification Enhancement Proposals (SEPs) and on governance matters. They approve new Maintainers, breaking changes and major revisions of the specification. Each has administrative rights on every MCP repository and appears in `MAINTAINERS.md`.

The group stays small. Rather than adding members, it delegates to Maintainers, to WG Leads who lead working groups, and to IG Facilitators who run interest groups. When it evaluates a candidate, it considers whether its makeup reflects the breadth of MCP adoption, including enterprise adopters that run MCP in production.